**Which wait is too long? Mapping Claude API latency levers to the number they move**

Latency on a Claude workload is several numbers, and each lever moves only some of them. The p50 is the median task time, p90 is the time nine tasks in ten beat, and p99 describes the slowest tasks. Time to first visible output is the gap before a user sees anything.

*Whole-task time.* Thinking is the reasoning a model does in tokens of its own. Switching it off, where the model permits that, takes those tokens away, so tasks usually finish sooner. No other lever trades away capability as steeply: a large share of quality can be lost. Some models also shift their reasoning into the visible reply, so output token counts belong next to the timings.

*First visible output.* A narrower setting, also accepted only by some models, disables up-front thinking alone. It pays off only where replies would begin with a long think, and it can lower quality as well.

*The slowest tasks.* Effort, model selection and thinking off shorten the typical task and its p90, yet none of them puts a bound on p99. That job falls to limits, retries and hedges. The right one depends on the cause, so the first step is learning why the slow tasks are slow.

*A consequence for measurement.* A stop is a limit enforced by the application's code or the API, such as a task timeout. When it sits above what healthy tasks need, p50 and p90 rarely change. A team that judges such a stop by its median will see little; the worst case is where it should be judged.